Ingrid is writing error handling for a service that enables workload identity federation rules for workspaces. So far it logs only the HTTP status, and she wants it to report something more specific than "403" when a call is refused.

The Claude API's Add Federation Rule Workspace endpoint (`POST /v1/organizations/federation_rules/{federation_rule_id}/workspaces`) has one specific error code, `sandbox_egress_restricted`, which comes with HTTP status 403. The code is found in the response body as the value of `error.details.error_code`. Ingrid can read that path on a failed request and log the code next to the status. Her handler should not stop there, because any method can also return the general HTTP errors, and this endpoint answers with 400 when the rule is archived.